Connector announcements are part of a Claude Enterprise rollout: admins should announce each connector as it is made available. The message should be clear about what does and doesn't change, namely that the connector is now available to members but each member still chooses whether to turn it on. Requests for new connectors should be routed through the access owner the organization has named.